Months after a hackathon, the developer of a recipe-scaling agent finds that the conversations from her trial runs still exist. She had expected them to vanish once each run finished, and she wonders whether something went wrong.

Nothing is broken. In Claude Managed Agents (beta), sessions are stateful resources, and their transcripts persist until you delete them. If she wants the hackathon runs gone, she has to delete them herself.

The same design shows up in the product's data-retention status. Claude Managed Agents is not eligible for zero data retention (ZDR). The one exception is self-hosted Managed Agents under Legacy ZDR. Permission policies, the settings that control which tool calls can run, are part of Managed Agents and carry this same ZDR status.